**Q: Calling the Claude Managed Agents list-memories endpoint over REST. I want everything under my clients folder, however deep. Pass `depth=-1` for unlimited?**

No, `-1` returns a `400` error. On `GET /v1/memory_stores/{memory_store_id}/memories` (beta), `depth` has just two behaviors: leave it out or send `0` for the entire subtree, or send `1` for immediate children only. For your case, omit it.

Scope the call with `path_prefix=/clients/`. The trailing `/` is required, and matching is by whole path segment, so `/clients-old/acme.md` wouldn't be included, just as `/notes/` leaves out `/notes-archive/todo.md`. The Python equivalent:

```python
page = client.beta.memory_stores.memories.list(
    store.id,
    path_prefix="/clients/",
)
```